**Minimal base image, self-hosted Claude Managed Agents workers, moving from plain containers to Kubernetes. Same package list?**

Almost: Kubernetes adds one package. Every custom sandbox image, meaning the image in which a session's worker runs, needs these four:

- Git, version 2.38 or later
- `curl`
- `jq`
- ripgrep, because the worker's `grep` tool uses it to search

On Kubernetes, also install an `nc` that supports the `-z` and `-w` options and IPv6. The sandbox's startup checks call it, so confirm that the build of `nc` you install has all three capabilities. Check the Git version in your base image too, since anything older than 2.38 falls short.